**Q: We already have a CRM, shared calendars and a team chat, and nobody wants to switch. What jobs would Claude's Sales plugin take on, and what does it work from?**

The Sales plugin in the Claude marketplace works from the tools your team already uses: CRM (customer relationship management system), email, calendar and chat. It can also work from files that you upload. With those inputs, its listing names five jobs. It preps calls, summarizes and follows up, researches accounts, reviews deals and pipeline, and writes the forecast. A team with an existing CRM, calendar and chat setup can therefore keep those systems as the material the plugin draws on.